# Worked Example: Looking for ServiceTrade

Suppose an owner using Anthropic's Small Business plugin asks to connect ServiceTrade in order to look up work orders. The build-connector skill's discovery file lays out the path for Claude to follow.

The opening call uses the exact product name:

```
ToolSearch({query: "ServiceTrade", max_results: 5})
```

Assume nothing relevant returns. The skill calls for one more attempt with the vendor's category in place of the brand, here `"field service management"`. Assume that this retry and the MCP Registry search that follows it are also empty, so the search moves to Zapier.

Because the plugin declares the Zapier MCP in its `.mcp.json`, that connection is normally present. Claude is to call `ToolSearch` for `discover_zapier_actions`, Zapier's own tool for discovering apps and actions, and run it with the exact name ServiceTrade.

Two outcomes are possible if the app is listed. In one, Zapier carries the app but lacks the trigger or action this job requires. The skill does not count that as a match, so Claude should tell the owner plainly and proceed to look for a documented API. In the other, the needed action is there, and the question becomes fit and cost.

An on-demand lookup at low volume is what the discovery file calls a good fit for Zapier, as is any case where the alternative is a fragile custom build. Had the owner wanted large volumes of historical data pulled, the fit would be poor, and the same holds wherever costs would add up, since Zapier bills per task. Before committing, Claude is to consult `zapier.com/pricing.md` for plan tiers and how tasks are billed, then put the estimate in front of the owner.